Every internal tool at a mid-sized advertising agency is registered in Okta as a service application, and the engineer adding a campaign-brief drafting bot wants it treated the same way. Her first sketch gave the bot its Okta identity for internal systems and a separate, hand-managed credential for calling Claude. She would prefer one identity.

Claude Platform supports this through Workload Identity Federation (WIF), which lets a workload authenticate to the Claude API with short-lived identity tokens from the organization's own identity provider. Okta is one such provider: Okta service application identities can be federated to the Claude API.

The bot's Okta service application is therefore the identity to federate. The setup involves WIF's three core concepts, namely service accounts, federation issuers and federation rules, and Anthropic's guide "Use WIF with Okta" covers the Okta-specific steps.